Ravi's C# moderation service calls Claude through an API provider that has no built-in way to fall back on its own side. He patched the gap with nested try/catch blocks around every call, and the same logic is now copied into a dozen files.

The Anthropic C# SDK's Anthropic.Bedrock package has a component meant for this case. Version 0.9.0, released on 2026-06-09, added a client-side fallbacks middleware for API providers that do not support server-side fallbacks. Client-side means that the fallback logic runs in the SDK client within Ravi's application, not at the provider. That release also added support for `claude-mythos-5` and `claude-fable-5` with server-side fallbacks on refusal, so the two mechanisms arrived together. Ravi should upgrade Anthropic.Bedrock to 0.9.0 or newer and use the middleware in place of his copied blocks.